**Answering Claude when a tool has nothing to report**

Not every client tool produces output, yet its call still needs an answer in the Claude API. An empty result handles this case: send the block with only `type` and `tool_use_id`. When there is output, a string covers simple values, and a list of `text`, `image`, `document` or `search_result` blocks covers richer ones (computer use and browser use member results are more restricted). The optional field of the `tool_result` block that holds this output is `content`.

```json
{
  "role": "user",
  "content": [
    { "type": "tool_result", "tool_use_id": "toolu_01A09q90qw90lq917835lq9" }
  ]
}
```